**Null versus missing in Anthropic Go SDK responses**

*I assumed that once a Claude API response is decoded into Go structs, an explicit null and an absent key look the same. Is the difference lost?*

It is kept. The struct field holds its zero value in both cases, but the Anthropic Go SDK records per-property metadata in the response's `JSON` field, and `.Raw()` on an entry returns the raw JSON text. An explicit null yields `"null"`, which equals `respjson.Null`. An absent key yields the empty string, which equals `respjson.Omitted`. A number that was sent comes back as its text.

Here `Animal` is an illustrative response struct:

```go
raw := `{"owners": 1, "name": null}`

var res Animal
json.Unmarshal([]byte(raw), &res)

res.JSON.Owners.Raw()                  // "1"
res.JSON.Name.Raw() == respjson.Null   // true
res.JSON.Age.Raw() == respjson.Omitted // true
```